The Databricks Genie connector, which lets Claude put natural-language questions to Databricks Genie over MCP, operates within existing access rules. Its Claude marketplace listing says that Unity Catalog permissions are always enforced. The consequence it draws covers people and software alike: users and agents can only query data that they are allowed to access.